A research lead at a market analysis firm has confirmed that his agent is allowed to spawn helper threads. Now he wants to know which helpers it can call on, and whether it can make up new ones on the spot.

The Claude Managed Agents beta Sessions API answers both questions in `BetaManagedAgentsSessionMultiagentSubagentsEnabled`, the form of the subagents setting with `type: "enabled"`. Its `predefined_agents` field is an array of `BetaManagedAgentsSessionThreadAgent` objects. These carry the full `agent` definitions of saved agents that this agent can spawn as session threads, so he can read each one in full.

The `inline_agents` field, of type `BetaManagedAgentsMultiagentInlineAgents`, covers his second question. It says whether the agent can define inline agents when it spawns session threads. Unlike predefined agents, inline agents are not saved.